The worry that an AI coding tool will weaken junior engineers can be met by having them seek understanding first and edits second. A junior and a colleague can run this prompt together, with `@file` pointing at a real file:

```
Explain @file and where it is called from
```

The request covers both the file and its callers, and it comes ahead of any request for a modification. Used in this way, Claude Code works as an explainer, which is the habit the Claude Code champion kit encourages.